An accounts clerk at a wholesale business wants every document that has gone on to the company's ERP system to carry its own record of what happened to it, without her building those records one by one.

The Wflow plugin for Claude has a skill for this called `audit-trail`. It generates an audit-trail PDF, meaning the document's event history, and attaches that PDF to each document as a regular attachment. The skill applies to wflow.com documents in the "Sent to ERP" state, whose identifier is `SentToERP`, so those are the documents the clerk should have in view. Both steps, generating the PDF and attaching it, run through the wflow MCP, and the plugin requires the wflow MCP server.